Deshawn, a junior accountant, wants help rehearsing what to say in his first annual review. Nobody else on the finance team needs the result, and with a human colleague he would have sent a quiet direct message.

The same move works with Claude Tag, where Claude sits in the workspace like a teammate: anything Deshawn would DM a person about, he can DM to Claude. Work that is only his belongs there.

He should know what a DM changes. The answer stays with him, so colleagues cannot read it and reuse it. A correction that Claude saves in the DM also stays with him and does not improve Claude's replies for the rest of the team. That suits review preparation. A question about the month-end checklist, which others could use, fits better in the public channel where that work happens.